A head of product marketing has been burned before by analyses that came back as scattered notes. Before feeding his materials to Claude, he asks what shape the result will take. The guideline-generation skill in Tribe AI's Brand Voice plugin for Claude Cowork merges all findings into one unified guideline document, following the template in `references/guideline-template.md`.

Three key sections are called out. The "We Are / We Are Not" table pairs each brand attribute with its counter and serves as the core brand identity anchor. Voice Constants vs. Tone Flexes clarifies what stays fixed across all content and what adapts by context. The Tone-by-Context Matrix rates contexts such as cold outreach, enterprise proposals and social media on formality, energy and technical depth. Whatever mix of documents, transcripts and reports he supplies, the findings are synthesized into this single structure.